**My old bookmark for claude.ai/design just takes me to Claude now. Am I right that the separate site was shut down on purpose?**

You're right. Anthropic closed the standalone Claude Design site at claude.ai/design on December 14, 2026, and visiting that address now opens Claude, so your bookmark is behaving as intended. The reason Anthropic gave in its changelog is that designing no longer needs a separate site. Claude Design was built into Claude itself, which lets you start a design in any chat, in Claude Code, or from the Artifacts page, and go from an idea to a design within one conversation.